Section 4, Legal Entitlement, of the Anthropic SDK for Rust's Individual Contributor License Agreement (CLA) v2.2 has the Contributor represent that they are legally entitled to grant the license. If an employer has rights to intellectual property the Contributor creates that includes the Contributions, the Contributor represents one of three things: they have permission to contribute on the employer's behalf, the employer has waived those rights for the Contributions, or the employer has executed a separate Corporate CLA with Anthropic, PBC.